# Decision Guide: `estimated_overage_spend` or `attributed_list_price`?

The Claude API endpoint `GET /v1/organizations/analytics/skills` (Get Skill Usage; Claude Enterprise plan, API key with the `read:analytics` scope) attaches two money figures to each skill. They answer different questions.

| Question | Field |
|---|---|
| How much of our metered overage involved this skill? | `estimated_overage_spend` |
| How much usage value involved this skill, however it was funded? | `attributed_list_price` |
| How much extra did the skill itself cost? | Neither |

**Pick `estimated_overage_spend` to compare with spend reports.** It takes each member's daily metered overage spend, after discounts and before credits, and allocates it across the skills that member used. The organization's spend reporting and the Cost & Usage API use the same cost basis, so the figures are directly comparable. Skill rows add up to at most those totals, because spend with no skill attribution, including any member-day without a skill invocation, is not represented. Overage means usage beyond included seat allowances: seat-covered usage bills nothing and allocates $0. Treat the number as an estimate, not a billing figure. Claude Code, Cowork and Office Agent spend is attributed per request, whereas claude.ai chat spend is approximated in proportion to skill-invoking messages.

**Pick `attributed_list_price` to see value that seats absorbed.** It prices the member requests attributed to the skill at list (rate-card) price, and seat-covered usage counts. Because it is undiscounted, it does not tie to billed spend or to the organization's spend reporting, so it should not be reconciled against either. It also omits claude.ai chat.

**Pick neither for a savings estimate.** Both fields describe the requests or messages that involved the skill. Those same requests would still have cost something with the skill inactive, so neither is the skill's incremental cost.